Operations in the Claude Files API fall into four groups. Upload stores a file and returns a `file_id`. Reference means naming that `file_id` in a Messages request so that the content isn't sent again. Download retrieves files that skills or the code execution tool created; files that the developer uploaded cannot be downloaded. Management consists of list, retrieve and delete operations on stored files.